**How much of the last `user` message may be edited?**

Only the result for the call that has news. After an empty or truncated Claude response is left out of `messages`, an application puts a new async result into the last `user` message by adding a block or replacing that call's block. Everything else in the message is preserved. One block can look obsolete once a fresh result sits next to it, yet it must remain because it says how an earlier `wait` ended: the wait call's answer.